Daniel, a product manager, has a feature shipping on Thursday. He still has to write the announcement, he has a pile of customer comments that should shape what the team builds next, and his director will ask afterward how the release was received. He also dislikes text that sounds as if someone else wrote it.

The LaunchNotes plugin, an Anthropic-verified entry in the Claude plugin marketplace, covers each of those jobs according to its listing. The listing says it lets users "draft your announcements, turn feedback into roadmap items, and recap how your launches land, in your own voice." For Daniel, drafting handles the Thursday announcement, the feedback step turns customer comments into roadmap items, and the recap gives him material for his director. He can find the plugin at claude.com/marketplace/plugins/launchnotes.